**Q: How do I submit several Claude prompts as one background job from Python?**

Use the Message Batches API through the Python SDK by calling `client.messages.batches.create` with a `requests` list. Each entry is a `Request` with a `custom_id`, your label for recognizing its result later, and `params`, holding the Messages API parameters.

```python
import anthropic
from anthropic.types.message_create_params import MessageCreateParamsNonStreaming
from anthropic.types.messages.batch_create_params import Request

client = anthropic.Anthropic()

message_batch = client.messages.batches.create(
    requests=[
        Request(
            custom_id="request-1",
            params=MessageCreateParamsNonStreaming(
                model="claude-opus-5-6",
                max_tokens=16000,
                messages=[{"role": "user", "content": "Summarize climate change impacts"}]
            )
        ),
    ]
)

print(message_batch.id, message_batch.processing_status)
```

Add more `Request` items for more prompts. The call returns a batch object: `id` identifies the batch when you check on it or fetch results, and `processing_status` reports where it stands.